Balances between related entities should net to zero when they are consolidated. To make sure they do, the receivable and payable balances are pulled for every pair of entities, and what one entity shows as receivable is compared with what the other shows as payable. Differences are found and resolved, each transaction is confirmed as recorded by both parties, and the elimination entries for consolidation are checked for correctness. Anthropic's finance plugin, in the anthropics/knowledge-work-plugins repository, documents this work in its `reconciliation` skill under the name intercompany reconciliation.